# How to send a user message to a Managed Agents session on Amazon Bedrock

Claude Managed Agents sessions on Amazon Bedrock receive input through the beta Send Events endpoint, POST `/anthropic/v1/sessions/{session_id}/events`. This guide sends one text message with curl.

**1. Set the variables.** The command reads `AWS_REGION`, `SESSION_ID`, `AWS_ACCESS_KEY_ID`, `AWS_SECRET_ACCESS_KEY` and `AWS_SESSION_TOKEN`.

**2. Sign the request.** The call is authenticated with AWS Signature Version 4. The `--aws-sigv4` option takes `"aws:amz:$AWS_REGION:bedrock"`, `--user` carries the access key ID and secret key joined by a colon, and the session token travels in the `x-amz-security-token` header.

**3. Add the headers.** Besides `Content-Type: application/json`, the request sets `anthropic-version: 2026-10-21` and `anthropic-beta: managed-agents-2026-04-01`.

**4. Write the body.** It holds an `events` array, here with a single `user.message` whose `content` is one text block.

```bash
curl https://bedrock.$AWS_REGION.amazonaws.com/anthropic/v1/sessions/$SESSION_ID/events \
    -H 'Content-Type: application/json' \
    -H 'anthropic-version: 2026-10-21' \
    -H 'anthropic-beta: managed-agents-2026-04-01' \
    --aws-sigv4 "aws:amz:$AWS_REGION:bedrock" \
    --user "$AWS_ACCESS_KEY_ID:$AWS_SECRET_ACCESS_KEY" \
    -H "x-amz-security-token: $AWS_SESSION_TOKEN" \
    -d '{
          "events": [
            {
              "content": [
                {
                  "text": "Summarize claim 2291.",
                  "type": "text"
                }
              ],
              "type": "user.message"
            }
          ]
        }'
```

**5. Read the reply.** A successful call returns a `BetaManagedAgentsSendBedrockSessionEvents` object. Its `data` field is an array of `BetaManagedAgentsBedrockInputEvent` objects listing the events that were successfully sent to the session, so the message above comes back as an entry in that array.

One request may carry up to 1000 events, and the session applies them in order.